Edits that people make to a legal template while using it can show where the template could be improved, and a change in laws, policies or best practices is a reason to revise it. Anthropic's Legal Productivity Plugin builds both ideas into the template lifecycle of its legal-response skill (`/legal-response`): tracking modifications made during use is the Feedback stage, and revising in response to legal, policy or best-practice changes is the Update stage.